**What happens if I leave out `thinking` on newer Claude models?**

*Claude API, TypeScript SDK. No `thinking` param in my request means no thinking, correct?*

Not on Claude Opus 5 and later or Claude Sonnet 5 and later. On those models, omitting `thinking` entirely gives you adaptive thinking, the mode you would otherwise request with `thinking: {type: "adaptive"}`. This Claude Opus 5.6 request therefore runs with adaptive thinking even though it never mentions it:

```typescript
const stream = client.messages.stream({
  model: "claude-opus-5-6",
  max_tokens: 64000,
  messages: [{ role: "user", content: "Write a story" }],
});
```

The behavior is easy to miss, because on Opus 5+ and Sonnet 5+ the thinking `display` setting defaults to omitted and thinking text comes back empty. To see summaries, send `thinking: { type: "adaptive", display: "summarized" }`.